The MCP Enterprise Interest Group (Enterprise IG) overlaps directly with the Gateways IG on gateway and proxy behavior patterns for the Model Context Protocol. The two Interest Groups divide the subject between them: the Enterprise IG contributes enterprise deployment context, while the Gateways IG concentrates on technical gateway specifications.